# Five mistaken beliefs about Claude's web fetch tool

These corrections concern web fetch in the Claude Messages API, the tool that retrieves webpages and PDFs.

**"Once the tool is enabled, every question triggers a fetch."** A reference to a specific page triggers it, and a topic does not. Given "Summarize this article:" and a URL, `claude-opus-5-6` fetches. Given "What are best practices for REST API design?", it answers directly.

**"Leaving out `max_uses` gives a safe default."** No default limit exists. When set, `max_uses` caps fetches within one turn, failed ones included. If the turn is resumed with a resumption token (Resumable Messages, beta), the cap applies per request and the turn's total can be higher.

**"An allow list and a block list work together in one definition."** A tool definition takes `allowed_domains` or `blocked_domains`, never both. Separately, an organization admin can set allowed or blocked domains on the Claude Console's Capabilities page while web fetch is on.

**"Every version takes every option."** Dynamic filtering starts at `web_fetch_20260209`, `use_cache` at `web_fetch_20260309`, and `response_inclusion` at `web_fetch_20260318`. Microsoft Foundry deployments hosted on Azure support only `web_fetch_20250910`.

**"Dynamic filtering needs a code execution entry in `tools`."** Dynamic filtering, in which Claude writes and runs code to trim fetched content before it enters context, does run on the code execution tool. The API enables that tool for the request by itself, so this Python SDK call is complete:

```python
import anthropic

client = anthropic.Anthropic()
response = client.messages.create(
    model="claude-opus-5-6",
    max_tokens=4096,
    messages=[{"role": "user", "content": "Fetch https://example.com/report and list its conclusions."}],
    tools=[{"type": "web_fetch_20260318", "name": "web_fetch"}],
)
```

The feature is available with Claude 4.6 and later models and with Claude Mythos Preview.